A team maintaining a florist's ordering assistant runs claude-sonnet-4-6. They want it to reason between stock lookups, and the sample code they found names claude-opus-5-6. They need to know whether their model is covered.

Claude Platform's example "Build an agent that thinks across tool calls" lists these supported models:

- Fable: claude-fable-5-2, claude-fable-5-1, claude-fable-5
- Mythos: claude-mythos-5-2, claude-mythos-5-1, claude-mythos-5, claude-mythos-preview
- Opus: claude-opus-5-6, claude-opus-5-5, claude-opus-5, claude-opus-4-8, claude-opus-4-7, claude-opus-4-6, claude-opus-4-5-20251101
- Sonnet: claude-sonnet-5-6, claude-sonnet-5-5, claude-sonnet-5, claude-sonnet-4-6
- Haiku: claude-haiku-5-5, claude-haiku-4-5-20251001

The team's claude-sonnet-4-6 is among these twenty. The example builds an agent that calls a `get_record` tool, thinks after each result, and carries its reasoning between turns. Its Python code sets the model through the `model` argument of `client.messages.create`. Two listed IDs carry date suffixes: claude-opus-4-5-20251101 and claude-haiku-4-5-20251001.